**Q: Haiku supports prefill, right? So I can move my continuation script from claude-haiku-4-5 to Claude Haiku 5.5 without touching it?**

No. Prefill support belongs to Claude Haiku 4.5 specifically, and the newer Haiku model doesn't share it. Assistant-message prefill means sending a Claude API request that ends with an assistant message for the model to continue. The legacy Claude Haiku 4.5 (`claude-haiku-4-5`) accepts that, while Claude Haiku 5.5 returns a 400 error, as every current model does.

Your script needs changes before the move. Claude Haiku 5.5 is a current model, and current models accept much larger `max_tokens` values (up to 128K output tokens), so one request usually suffices. For a reply that still gets cut off, replace the prefill with a new user turn asking it to continue.